Sometimes a field is visible when a PDF page is viewed as an image but has no entry in `form_structure.json`, the file of extracted labels, lines and checkboxes. The instruction to Claude in that situation is to apply visual analysis to those particular fields. Fields that extraction did detect keep their structure-based coordinates. This mix of extracted structure and image inspection is called the Hybrid Approach in FORMS.md, the guide to filling PDF forms in the pdf skill of Anthropic's anthropics/skills repository.